A coding bootcamp once had students work only on remote machines. The coordinator now wants them running Claude Desktop sessions on their laptops, so he switched the admin console value to `false`, yet local sessions remain off.

The laptops still carry this managed setting:

```json
{ "disableDesktopLocalSessions": true }
```

In Claude Desktop v3.1623.0 or later, `true` on the computer, or in server-managed settings once Desktop has fetched them from the admin console, turns off local sessions even when the other source says `false`. To loosen the key, he removes `true` wherever it was set. `disableSshSavedPasswords`, which turns off saved SSH passwords, follows the same rule.

An administrator who wants either restriction to hold sets the JSON boolean `true` both in server-managed settings and on each computer. The key then still applies while Desktop has only one source.